Lena wants three things from Claude Code in her startup's repo: run the typecheck freely, check with her before pushing, and never open the environment files. So far she has relied on reading each prompt carefully.

Permission rules decide what Claude is allowed to run, read and fetch. She sets them in `.claude/settings.json`:

```json
{
  "permissions": {
    "allow": ["Bash(pnpm tsc --noEmit)"],
    "ask": ["Bash(git push *)"],
    "deny": ["Read(./.env)", "Read(./.env.local)", "Read(./secrets/**)"]
  }
}
```

The typecheck sits under `allow`, pushes under `ask`, and the files to keep closed under `deny`. The `.env` rule belongs in `deny` because those rules hold in every permission mode, including auto and `bypassPermissions`. To confirm it, Lena asks Claude to open `.env` with the `Read` tool, and Claude Code blocks the call. Rules match tool calls, so a script that opens the file isn't covered.